**Q: I vetted a remote MCP server's tools when I added it to Claude months ago. I'm done checking, aren't I?**

Not quite, because the tools you reviewed may not behave the same way today. With a custom connector, Claude calls tools supplied by a remote MCP (Model Context Protocol) server, and that server's developer defines what the tools do. Developers may update tool behavior unexpectedly, and a change can lead to unintended or even malicious behavior. Keep monitoring how the connector's tools behave over time, and pay attention to their inputs and outputs. If a tool starts acting in a way you don't want, you can disable it in Claude's "Search and tools" menu or disconnect the connector in Claude's settings.